**The URL policy as the SDK's only URL check**

The URL policy, passed as `url_policy` in Python or `urlPolicy` in TypeScript, is what makes the SDK examine addresses in the beta browser toolset. Leave it out and the SDK checks nothing; the Claude API doesn't filter the URLs Claude opens either. Write it to refuse each `navigate` URL the task has no use for. Its reach ends at the URL in a `navigate` call, so don't count it as a network control.